"We run Claude on Google Cloud" is all that the ticket says. The engineer assigned to a crop planning tool for farm cooperatives finds two Google-related packages for the Anthropic C# SDK on NuGet and can't tell them apart.

The question to ask is who manages the offering, because Claude Models on Google Cloud comes in a Google managed form and an Anthropic managed form.

- **Google managed:** install `Anthropic.Vertex`.
- **Anthropic managed:** install `Anthropic.GoogleCloud` and use `AnthropicGoogleCloudClient`. This client is in beta.

If the cooperative's account turns out to be the Anthropic managed one, the install command is:

```bash
dotnet add package Anthropic.GoogleCloud
```

For the Google managed offering, the command names `Anthropic.Vertex` instead. The package called `Anthropic.GoogleCloud` is not the general Google package, despite its name. It serves the Anthropic managed offering.